Kavita teaches statistics and is building a small assistant on the Messages API. Her students ask it to compute things, and she wants the reply to rest on a calculation that was actually run. Her first plan was to rent a server, take whatever script Claude proposed, run it herself, and send the output back.

Code execution, a tool in the Messages API, covers this. It gives Claude a container on Anthropic's side, a place where Claude can run the Python it writes. Claude then answers from what that code prints. Kavita adds one entry to her request's tools list, shown here in Python:

```python
TOOLS = [{"type": "code_execution_20260120", "name": "code_execution"}]
```

She passes it as `tools=TOOLS`. The writing, running and reading of the output all happen on Anthropic's infrastructure, so the server she was about to rent is not needed for this job.